An excavator-rental company learns that a former contractor still had a login to the machine hosting its fleet-availability integration. No key is known to be stolen, so the developer wonders whether the automation keys can stay active.

They can't. The integration is a research preview MCP tunnel in Claude Enterprise, and its page says "Use connect tokens for this tunnel." For such a tunnel, or one showing a **Beta token**, an Owner revokes each active Tunnels API key when any of these could be exposed:

* a Tunnels API key
* a cluster
* a host
* an Owner's account

The Owner (Owner or Primary Owner) opens the **Tunnels** page from **Organization settings > Tunnels** in claude.ai, selects **Manage keys** under **Tunnels API**, and revokes every active key, not just a suspect one. Because a host is involved, the company then follows the procedure for a compromised MCP tunnel.